**Comparison: resume-driven hiring and Skillfully's simulations**

Skillfully is a recruiting company whose Claude-powered job simulations let candidates show skills in realistic workplace scenarios. Anthropic's case study on the company contrasts this method with conventional alternatives on several points.

**What the employer looks at.** Under resume-driven hiring, an employer reviews what applicants say they can do. Skillfully CEO Brett Waikart said employers are frustrated with this because applicants can use AI to rewrite their resumes en masse. In an interactive simulation, the employer instead observes the skills a candidate can actually bring to the job.

**Time and cost.** According to the case study, employers on Skillfully's platform saw hiring cycle time fall by 50% on average, and the total cost to hire fall by 70%.

**Who gets noticed.** Traditional resume screening can miss hidden talent. Bloomberg and other major employers use Skillfully in campus recruiting at HBCUs (historically Black colleges and universities) and other diverse institutions. Students get access to simulations before recruiting events, where they can experience potential roles firsthand and receive constructive feedback.

**A second comparison, between AI solutions.** Skillfully also compared the AI solutions that could power its platform. The others it evaluated needed extensive fine-tuning, meaning extra model training, for each new simulation. The case study, which does not specify a Claude model version, says Claude delivered superior performance immediately. Skillfully produces a large weekly volume of simulations with Claude and no complex fine-tuning.